**Model-reply records outlast their sessions**

Model-reply records are entries that a self-hosted Claude Managed Agents server keeps, one per reply from the model. They let an administrator find the session that a reply belongs to and the people behind it. The default retention is 45 days, and deleting the session doesn't remove them early. A record carries IDs and no conversation content. If single sign-on is in use, it also carries people's identifiers, and such an identifier can be an email address.